**Who decides how much Claude thinks?**

Two mechanisms on Claude Platform govern the amount of thinking a model does, and they put the decision in different hands. Under *extended thinking*, the manual mode found on earlier models, the developer sets `budget_tokens`. Under *adaptive thinking*, the model makes the choice itself, and the developer steers it with the *effort* parameter.

Claude Opus 4.6 is listed with both terms. It offers adaptive thinking, and extended thinking is deprecated on it. Its effort default on the Claude API is `high`.

The current models differ in how their adaptive mode is labeled:

| Model | Thinking | Default effort (Claude API) |
|---|---|---|
| Claude Fable 5.2 | Adaptive (always on) | `high` |
| Claude Opus 5.6 | Adaptive (always on) | `medium` |
| Claude Sonnet 5.6 | Adaptive (always on) | `medium` |
| Claude Haiku 5.5 | Adaptive | `medium` |
| Claude Opus 4.6 (legacy) | Adaptive (extended deprecated) | `high` |

Three models carry the "always on" mark. Claude Haiku 5.5 and Claude Opus 4.6 do not.

The effort column answers a second question as well. In Anthropic's model comparison tables, a blank in place of a default value means that the model does not support the effort parameter. All five rows above have a value, so all five models accept it.

Only one current model shares the `high` default of Claude Opus 4.6, and that is Claude Fable 5.2. It is also the most expensive current model by base price, at $8 for input and $40 for output per million tokens, compared with $5 and $25 for Claude Opus 4.6. Its reliable knowledge cutoff, the date through which its knowledge is most extensive and reliable, is June 2026.